The retail example in Claude for commerce, an open-source blueprint for commerce agents on Claude, runs its storefront on the built-in components: search, comparison, plans, cart, checkout, and memory. Its merchant portal shows the daily digest, staged restocks and listing fixes, and the analysis delegate, an optional runner of read-only queries, over a SQL view. The telecom example gives customers account context and a plan matrix, and gives merchants plan mix and price moves that state the lines affected. Both examples use fictional data.